Being ready to build from the first minute is the reason Anthropic gives for running a first prompt ahead of one of its workshops. The rest of the checklist is a GitHub account able to add a GitHub Action to a repo, git and Node on the laptop, and an installed copy of Claude Code that is signed in with any paid Claude plan (the company's plan, if there is one). This setup applies to Claude Code, Level 2.